**Worked example: a recurring spreadsheet report**

Suppose a founder runs `/launch-your-agent` in Claude Code and says: "Every week I want a spreadsheet built from data in a service I log in to, and the agent should remember my corrections." The launch-your-agent skill treats its interview as a mapping exercise, not a form, so each part of that answer fixes a Claude Managed Agents primitive.

*"Every week."* The work is recurring, which calls for a scheduled deployment on cron instead of an on-demand session or an app-triggered run. The skill writes `deployment.json`, creates the deployment with `POST /v1/deployments` and checks it with a manual `/run`.

*"A service I log in to."* The input sits behind a login, so the agent gets an entry in `mcp_servers[]` and a vault for the credential, assuming the credential is on hand. The vault is created with `POST /v1/vaults` plus `/credentials`, and `vault_ids` are passed when the deployment is created. Had the agent been offered through the founder's own product, the skill would point to a vault per user.

*"Remember my corrections."* Learning means a memory store, created with `POST /v1/memory_stores` and attached through a session's `resources[]`.

*"A spreadsheet."* The xlsx skill produces it. The Files API at `/v1/files` retrieves it by listing with `?scope_id=` and downloading, and the same API uploads eval cases and on-hand inputs.

Nothing in the request suggests several agents, so the build keeps the default single agent. This follows the skill's rule of beginning from the defaults and finding only what v0 needs beyond them, neither quizzing the founder on every primitive nor withholding one the job requires. The decisions land in a build sheet, `build-sheet.json` plus human-readable files, which fully determines the configuration.